**Q: I assume the Levels connector only shows Claude my recent glucose numbers, maybe today's. Is that right?**

No, it reaches further than that. The Levels connector for Claude lets you view long-range trends covering up to 12 months, in addition to your daily stats. Glucose data from your continuous glucose monitor is available as readings and as spikes, and you can also view what Levels calls Zones. The view isn't limited to glucose, either. Your meals and other Logs, which is Levels' capitalized term for logged entries, can be viewed in Claude, and so can your check-ins. The 12-month figure is the stated upper limit for long-range trends.